Before recommending a talk to her team, Priya, a staff engineer at an education startup, wants its agenda. Some colleagues care about technique, her manager cares about measurable gains, and she has to lead the team's change in working habits.

Anthropic's description of its on-demand webinar "Claude Code Best Practices: Power User Insights from Lightspeed Portfolio Companies" lists four topics. The first, advanced Claude Code techniques, presents power users' real implementations of subagents, hooks and multi-agent workflows. The second, ROI (return on investment) and workflow transformation, covers quantified productivity gains and before/after development process comparisons. The third, scaling adoption strategies, explains how senior engineers move teams from individual contributor workflows to AI supervision. The fourth, best practices from the field, draws patterns from companies spending $10k+/year on Claude Code.

Priya matches the first topic to her colleagues, the second to her manager and the third to herself.